**My agent in Claude Managed Agents has the right tools but needs know-how for a specialized workflow that I'd like to reuse. Which feature is meant for that?**

Look at Skills. In Claude Managed Agents (beta), Skills let you attach reusable, filesystem-based expertise to an agent, and they are intended for domain-specific workflows such as yours.

They answer a different need from permission policies, which you also configure on an agent. A permission policy (`auto`, `always_ask` or `always_allow`) controls which tool calls can run across the agent toolset, MCP toolsets and custom tools. A skill supplies domain expertise. If the gap is what the agent knows about the workflow, Skills are the feature to reach for.